**Does moving to custom roles have to be all at once? And could I accidentally restrict our Owner by doing it?**

You can migrate gradually. Claude Enterprise lets built-in roles and custom roles run side by side. Only members whose role is set to "Custom" are controlled by the group-and-role system, where groups are assigned to custom roles that grant capabilities. Members on the User, Admin or Owner roles get their permissions directly from that built-in role, and custom role permissions don't affect them. That means you can switch one team to "Custom" while the others stay as they are. Owners and Primary Owners aren't affected by custom role permissions and always have full access to all features.